**Short visible output that still hits the limit**

"The reply is only a few paragraphs, so why does it stop mid-sentence?" asks a developer whose grant-writing tool calls Claude Sonnet 5.5. He sized the output limit long ago by measuring typical drafts from requests that involved no thinking, and he now stitches cut-off replies together with follow-up calls.

On Claude Sonnet 5.5, thinking counts toward `max_tokens`, and it counts even when the thinking content isn't returned to the caller. A limit sized for a request without thinking can therefore run out before the reply finishes. He should set `max_tokens` with room for the thinking plus the reply he expects.

His teammate runs an agentic coding tool on the same model, where the advice is more specific: set `max_tokens` to 128,000, the maximum for Claude Sonnet 5.5, and stream the response.